# Self-check: true or false about a restored deployment

Test your understanding of what follows a database restore in self-hosted Claude Managed Agents. "Old release" means the release that the backup came from.

**1. The server and sandboxes should be started together.**
False. The old release's server starts without sandboxes, which leaves time to correct the restored records first.

**2. Service and command names are the same for every old release.**
False. A release earlier than 0.16.0 has earlier service and command names, and those are the ones to use from the server start onward.

**3. An environment key revoked after the backup stays revoked.**
False. Environment keys, which workers authenticate with, return to their state in the backup. A key revoked later works again until it is revoked a second time.

**4. A key created after the backup survives the restore.**
False. Keys created later are gone.

**5. An agent archived after the backup has to be archived again.**
True. Agents, environments, vault credentials and sessions are as they were in the backup, so later changes must be repeated.

**6. On Kubernetes, the corrections take two terminals.**
True. The first finds the server's Deployment name and keeps a port forward running:

```bash
server=$(kubectl -n cma-server get deployment -l anthropic.com/role=server -o jsonpath='{.items[*].metadata.name}')
kubectl -n cma-server port-forward --address 127.0.0.1 svc/$server 8400:8400
```

In the second, point the client at the server and make the corrections there.